Cache reads on the Claude API are input tokens served from the prompt cache, and they are billed at a small fraction of the base input price. The size of that fraction depends on the model. No one figure applies across all models, so a rate known for one model should not be reused for another. When estimating what prompt caching would save, look up the read rate for the specific model in use on the Pricing page.